The fast decision tree in the Zoom plugin's Meeting SDK Electron runbook, part of Anthropic's knowledge-work-plugins repository, maps symptoms to likely causes. Its first branch covers 401 or signature errors. For those, it points to three candidates: the claims in the backend signature, time skew, or a mismatch in the app credentials. The runbook separately lists the Meeting SDK signature/JWT as backend-generated and the app credentials as the Client ID and Secret.